Priyanka, a build engineer, works on a Linux machine that is not Arch. She wants Java code intelligence in Claude Code, but she has no package command to run for the server and must set it up by hand.

The jdtls-lsp plugin for Claude Code depends on Eclipse JDT.LS, a Java language server, and Linux distributions other than Arch require manual installation of it. The procedure has three steps.

1. Download the server from the Eclipse JDT.LS releases at https://download.eclipse.org/jdtls/snapshots/.
2. Extract it to a directory, for example `~/.local/share/jdtls`.
3. Create a wrapper script named `jdtls` in your PATH, the list of directories where the shell looks for commands.

The directory in the second step is only an example, while the script's name is given as `jdtls`. Priyanka also needs Java 17 or later, as a JDK and not just a JRE.